One hundredth of the Claude Mythos 5 base price of $10 / $50 per MTok (input / output) is the starting price of another Claude model with an equal 1M context and 128K max output. That model is priced from $0.10 / $0.50. Its thinking is adaptive, its effort parameter defaults to `medium` on the Claude API, and its knowledge is most reliable through Jun 2026. It is Claude Haiku 5.5.